Users sometimes report that a Claude API application is usually quick enough but now and then takes far too long. Reaching straight for a change that shortens the everyday wait can miss that problem, because the levers that move the typical wait differ from those that move the slowest tasks. The first step is to learn what makes those few tasks slow. They form the slow tail, also called slow outliers.